The Google Analytics by Markifact plugin for Claude does more than read reports. Its Claude marketplace listing says it manages four areas of a Google Analytics 4 (GA4) setup: key events, custom dimensions, audiences and property settings. The listing attaches a condition to all of these edits in one sentence: "Every change waits for your approval."